A senior developer at an airline distrusts certificates earned by watching videos and ticking boxes. When her manager suggests an AI program from Anthropic, she asks how people in it actually learn and how their skill is checked.

The program is the Frontier Deployed Engineer Residency, the first offering of Anthropic's Claude Frontier Academy, and it follows the medical model for building expertise. Anthropic draws the parallel in three parts. Doctors learn from practicing physicians, train on real cases, and are assessed before they practice alone. Likewise, engineers in the Residency learn from practitioners, practice on realistic cases, and are assessed on their work before they earn the credential. In practice, residents build a Claude system for a simulated enterprise and are graded on a new scenario, then lead a Claude deployment at their own organization for 12 weeks before a final practical.